**Harmonic in the Claude Marketplace**

Harmonic is one of the listings in the Claude marketplace on claude.com, found at claude.com/marketplace/plugins/harmonic. The page carries an "Add to Claude" button and sums up the offering in one line: "Discover, research, and enrich companies and people."

The three verbs in that tagline match what the listing offers. Users can search for startups and companies, enrich them, and research them, and all of this draws on Harmonic's proprietary data. According to the listing, that data covers millions of companies along with the people behind them, which is why the tagline names both companies and people.

A concrete output of this research is the company profile. The listing calls these profiles detailed and names four kinds of information that they include:

- funding
- location
- founders
- network connections

Two of the four items, founders and network connections, tie a company to people, while funding and location describe the company itself.

The listing also characterizes Harmonic as a whole. It presents the product as "an AI-powered research agent built into your workflow" and claims that users can "Discover startups earlier, research them faster, and act with confidence." These are the listing's own claims about the benefits of the product. The more specific statements are the scale of the data (millions of companies), its ownership (proprietary to Harmonic), and the four named contents of a profile.